Handling payroll and employee compensation through natural language is the stated purpose of one connector in Claude's marketplace. According to its listing, an AI assistant equipped with it can manage payroll operations and payroll processing as well as the compensation of employees. The connector is Zoho Payroll, also called the Zoho Payroll MCP Server, and its page at claude.com/marketplace/plugins/zohopayroll offers an option to add it to Claude.